**Worked example: correcting update directions for Claude for Android**

Priya tells her colleague Tomás that she cannot see the newest features in Claude for Android, the Claude mobile app on her Android phone. Tomás knows that missing features can mean the app needs a manual update, so he drafts a quick message:

> "Open the Play Store, tap 'See details,' then 'Manage apps & device,' and you're done."

His draft has three faults.

First, it skips a tap. After opening the Google Play Store app, Priya has to tap the profile icon, and she will find it faster if the message says that it is at the top right.

Second, two steps are reversed. "Manage apps & device" comes directly after the profile icon. "See details" comes later, on the "Manage apps & device" screen, under Updates available.

Third, it stops too early. Tapping "See details" only brings Priya to the "Update" button next to Claude for Android. She still has to tap that button, which is the final action of the manual update.

Tomás rewrites the message:

> "If the latest features aren't showing, your Claude app may need updating by hand. Open the Google Play Store app and tap the profile icon at the top right. Tap 'Manage apps & device,' then 'See details' under Updates available. Last, tap 'Update' next to Claude for Android."

The revised version has all five steps in the correct order and says "may need," because an update is a possible fix and not a guaranteed one.